**Q: Before I try it on a real workspace: the announcement command in the Claude Code Slack plugin writes the message and keeps it as a draft, correct?**

Correct. In the Slack plugin for Claude Code, part of Anthropic's knowledge-work-plugins repository under `partner-built/slack`, the command drafts a well-formatted Slack announcement and saves it as a draft:

```
/slack:draft-announcement <topic>
```

Its argument, `<topic>`, is the subject of the announcement. The plugin as a whole does provide tools to search, read, and send messages in Slack, but the documented result of `/slack:draft-announcement` is a saved draft of the announcement.